Findings first, then at most one open decision: a developer who asks for help with a slow Claude API application should get a first reply in that order. If the repository holds two services that call the API and the request doesn't say which one is slow, asking which workload is meant can be that decision. Anything the request or the code already answers is not asked. The restriction questions are counted separately. This limit on up-front questions is a rule of `/claude-api latency-optimize`.